**The pass mark for the cosign script**

The cosign script for a Claude Enterprise MCP tunnel release prints `Verified` once for each artifact whose signature and provenance check out: the Helm chart, `tunnel-gateway`, and `tunnel-client`. A count of three is a pass. Deploy by the digests that were just checked, and copy the release to a private registry if you use one. Any smaller count means the release is not to be deployed.